**The "Allow bypass permissions mode" setting**

"Allow bypass permissions mode" is the switch that makes Bypass permissions, the mode in which Claude Code skips most permission prompts, usable in Claude Desktop's Code tab on Pro, Max, and Ultra plans. You enable it under **Settings > Code** or **Settings > Claude Code**. Team and Enterprise plans work differently, because organization policy controls the mode there. Whatever the plan, restrict the mode to sandboxed containers or VMs.